Wanting three-sentence answers, fuller write-ups or a more casual voice from Claude Fable 5.2 is a prompting matter, and the same goes for Claude Mythos 5.2. State the desired length and tone in the prompt. Moving the token-spending level up or down will not accomplish it, because reply length on both models is barely affected by the effort parameter.